**Choosing which plugins Claude Code may suggest in the terminal**

The Claude Code terminal can show suggestions to install a plugin, and administrators are able to say which marketplaces (plugin catalogs) those suggestions may draw from. That choice has no influence on the built-in tips. It is made in managed settings, by listing the marketplaces under `pluginSuggestionMarketplaces`.